Section 3 of the k12-teacher-skills Individual Contributor License Agreement v2.2 grants a patent license to Anthropic, PBC and recipients of software it distributes. The license is perpetual, worldwide, non-exclusive, no-charge, royalty-free, and irrevocable except as stated in that section. It lets them make, have made, use, offer to sell, sell, import, and otherwise transfer the Work, the agreement's term for products Anthropic owns or manages. It applies only to patent claims licensable by the Contributor that are necessarily infringed by the Contribution alone or by its combination with the Work to which it was submitted.